Anthropic's service is told about certain choices made on a host: a ban on auto mode in managed settings, a default of plan or accept edits mode, or a request for another model provider. Any one of these is reported. The reporting comes from Claude Code's self-hosted runners, which were changed to do this in release 2.1.337.